**Sprinto plugin tool names: do they all start with the same prefix?**

Yes. Each tool shown on the Sprinto plugin's listing in the Claude marketplace begins with `action__` (the word "action" followed by two underscores) and continues with an action name written in capital letters, with underscores between the words. A few examples from the list:

```
action__ADD_POLICY
action__ADD_VENDORS
action__APPROVE_RISK_V2
action__ARCHIVE_ORG_EVIDENCE_REQUEST
```

Most of the listed action names start with `ADD`, while others start with `ACCESS`, `APPROVE`, `ARCHIVE` or `ASSIGN`. Two of them, `action__APPROVE_POLICY_V2` and `action__APPROVE_RISK_V2`, end in `V2`. The Sprinto plugin helps authorized organization users manage audits, controls, risks, vendors, policies, evidence and more.